The contract-review example in Claude Managed Agents (beta) traces a workflow run, one execution of an agent-written program, that checks 300 contracts for a change-of-control clause. `workflow_run.created` comes first and `workflow_run.status_running` follows. While the work proceeds, phase events mark each phase, and every thread the run creates sends `session.thread_created`. Next, `workflow_run.status_ended` arrives with `result: {"type": "completed"}`. Only after that does the agent answer, "41 of the 300 contracts have one," and `session.status_idle` arrives with `end_turn`.